**Decision guide: Stable or Latest in Claude Desktop?**

A release channel determines which version of Claude Desktop you receive when the app updates. There are two.

**Stay on Stable if reliability matters most.** Stable is the default. Its versions come less often and after more testing, and the cost is that fixes and new features can reach you a few days after they reach Latest.

**Pick Latest if you want fixes and features sooner.** It delivers a new version about once a day and can be less reliable than Stable.

**Check that you can choose.** The setting is offered on all plans in Claude for Mac and Claude for Windows, version 4.29.0 or later. Linux, Microsoft Store installs, and computers with any Claude policy set by IT don't have it. On a cloud provider, your IT team sets the channel.

**Weigh the return trip first.** Claude Desktop only moves to newer versions. If you switch from Latest back to Stable, you keep the Latest version you have until a newer Stable version is released. During that gap you get no Stable updates, including urgent fixes, which can contain security fixes. A Latest update that has already downloaded still installs on restart. Don't reinstall to shorten the wait, since reinstalling can put data stored on your computer at risk, especially on Windows.

**Make the change** in Settings > Desktop app by selecting "Latest" or "Stable" for Release channel. A move to Latest affects the computer you're using and takes effect at the next update check. To check now, close Settings and choose Claude > Check for Updates (Mac) or Help > Check for Updates (Windows).